**Doesn't the tunnel log Claude in to my MCP server for me? I assumed the tunnel token handled that.**

That assumption is mistaken. An MCP tunnel on Claude Platform (research preview) carries encrypted traffic to your private Model Context Protocol (MCP) server, but it does not authenticate to that server. This holds whether the request comes from Claude Managed Agents or from the Messages API. If the server has its own authentication, such as OAuth or a bearer token, you provide it exactly as you would for any other MCP server, independently of the tunnel. In the Messages API, the place for it is the MCP connector's `authorization_token` option in `mcp_servers`, the request field that lists the servers. Configuring OAuth on each MCP server is your organization's responsibility.